A hiking app wants to tell users which trails are closed, based on a park's seasonal guide posted on the web. Rather than download and encode the file, the developer can give Claude's PDF support the address itself. With the Anthropic Python SDK, the Messages API call puts a `document` block with a `url` source ahead of the question, where `pdf_url` holds the guide's address:

```python
client = anthropic.Anthropic()
message = client.messages.create(
    model="claude-opus-5-6",
    max_tokens=1024,
    messages=[
        {
            "role": "user",
            "content": [
                {"type": "document", "source": {"type": "url", "url": pdf_url}},
                {"type": "text", "text": "Which trails are closed this season?"},
            ],
        }
    ],
)
print(message.content)
```

Two conditions apply. The platform has to permit URL sources, which base64-only ones such as Amazon Bedrock do not. And no organization admin may have turned off PDFs by URL in the Claude Console.